The Claude trial at a software company went well, and now support, HR and product all want in. The transformation lead is entering Phase 2 (Expansion) of Claude Academy's rollout playbook, where the skill flywheel starts: personal expertise becomes organizational capability.

He opens access to the next wave of departments and onboards their champions, the adopters who lead their peers. He clears the next tier of connectors through security and revisits the governance posture (how freely skills and plugins move) with pilot evidence; most organizations loosen it here. He stands up self-service resources and a tiered support path running champion → program team → Anthropic. He watches spend patterns and adjusts controls.

Champions each run a skills workshop for their department, surface team-built skills, promote the best into the department plugin, and share wins across departments in the champions channel.